Sam, a data engineer, has three commits on a feature branch, two staged files and a half-finished edit that isn't staged at all. His habit with other tools is to make a throwaway commit first so that the reviewer sees everything.

That step isn't needed with ultrareview, Claude Code's research preview for deep multi-agent review in the cloud. In any git repository, he runs the command with no argument:

```text
/code-review ultra
```

Claude Code reviews the diff between the current branch and the default branch, and that diff includes uncommitted and staged changes. Sam's commits, his staged files and his in-progress edit all fall within the scope.

Uncommitted changes in files named like credentials or keys, such as `.env`, are handled under the rules for uploading a local repository to a cloud session. Ultrareview also requires a claude.ai sign-in.